Using AI to help prepare a contribution to the Model Context Protocol (MCP) project is subject to written project rules. A developer who plans AI-assisted work on a repository in the `modelcontextprotocol` GitHub organization can find those rules in the project's AI Contribution Policy, which belongs to the standing policies that cover every MCP participant.